Seriousness alone does not make a trial event an unanticipated problem. When a single serious adverse event was expected and fits the risks already known, it remains simply a serious adverse event. Likewise, a departure from the protocol falls outside the category if it neither raises risk nor affects participants' rights. These two exclusions come from the clinical-trial-protocol skill, a Claude Code skill in anthropics/healthcare that generates preliminary clinical trial protocols for medical devices or drugs.